A solo financial advisor has a client review tomorrow and little patience for an assistant that stops before every lookup to ask whether it may go ahead. She wants to know how much back-and-forth to expect before she gets a document.

The `/pre-meeting` skill in Anthropic's Claude for Financial Advisors plugin builds a client review prep doc, and its instructions tell Claude that no question should ask permission to gather data. The questions it asks before writing the document are for facts that only the advisor holds. For example, the skill needs a household name or email address and the timeframe of the review (quarterly, annual or ad hoc). If either is missing, Claude is told to ask for both before doing anything else, defaulting the timeframe to quarterly if the advisor doesn't care which.